**Introductory lines for Claude Opus 5.6**

An introductory line is an opening sentence that says what the text below it is. Claude Opus 5.6 (`claude-opus-5-6`) needs one on a decision or handoff note that an application sends after tool results in a Claude API conversation. Without such a line at the start, Claude Opus 5.6 might ignore the note. For example, a note recording that a reviewer approved the second design should begin by announcing that a review decision follows, and only then give the decision.